**"Getting more out of the Claude Platform" (Code with Claude session)**

"Getting more out of the Claude Platform" was a session at Anthropic's Code with Claude event. Its billing opened with three goals: "Cut cost, manage context, boost intelligence." The session set out to show attendees how to put Anthropic's latest platform capabilities to work, and it was built around live demos. A recording of it was offered on the session's page at claude.com.